Programmatic tool calling is a Claude API feature that lets the model write one script to make a whole run of tool calls. The model isn't sampled again until that script finishes. It fits sequences that need no reasoning between calls. The feature carries a fixed overhead, so it gains little on a job of a few small calls, or where each call depends on reading the previous result.